Dele, who founded a logistics startup, is preparing a board update. He wants background on several companies, a view of the rivals he keeps watch on, and a record of how his market has changed over time. While reading about a research plugin for Claude, he asks what he would gain by linking it to the service behind its name.

The plugin is LMTY Skills, a set of AI skills for company and market research in the Claude marketplace. According to its listing, connecting LMTY provides three things: "Connect LMTY for public company profiles, your tracked competitors, and market history."

The profiles speak to his need for company background, the tracked competitors to his list of rivals, and the market history to the change over time. The listing ties all three to connecting LMTY, so that connection is the step Dele would take to get them.